**API-added async text needs no handling in application code**

The text that the Claude API adds for async tools appears in running results, in late results and possibly in the system prompt. An application neither writes nor parses any of it. The short reference that this text assigns to each async call (a custom tool call first answered with `"status": "running"`) falls under the same rule. Claude alone uses that reference. It differs from the call's `id`, which is the value that the application puts in `tool_use_id` when it sends a late result.